An attestation, in the Security posture feature of claude.ai, is the record of how an organization stands on one security control. For each control, Anthropic keeps the latest attestation and stores it in two parts. The first part is the set of fields, which holds details such as the control, the attested value and the account of the person who attested. The second part is the comment, the written answer saved with the attestation. Anthropic's storage rules are stated separately for each part, and some events and settings treat the two differently.